Whether an intervention is a device, a drug or a biologic decides which regulatory research follows, so the Clinical Trial Protocol skill from Anthropic's anthropics/healthcare repository loads that information at the start of its research step. Along with the type, Claude collects the intervention's name, description, indication and target population, plus the initial context and discovery clarifications. All of these come from one file, `waypoints/intervention_metadata.json`.